Claude's work in Slack channels is paid from the organization's usage balance, and no member's seat is charged for it. That stays true even when a cost report lists channel spend next to a specific Slack user ID. Such a row, returned by the Claude Enterprise Analytics API's beta cost endpoint under `claude_tag_user_id`, says whom the work is attributed to without moving the charge. The feature behind it is Claude Tag's per-user attribution.